Platform support for retrying refused batch requests with Claude is marked stable in every place where it is listed. The pattern resends Message Batch requests with the stop reason `refusal` to another model. It is stable on the Claude API, Amazon Bedrock, Amazon Bedrock (bedrock-runtime), Claude Platform on AWS, Claude Models on Google Cloud (Anthropic managed), Claude Models on Google Cloud (Google managed) and Microsoft Foundry.